A developer at a moving-company estimator wants requests under `/boxes` sent to one machine and those under `/trucks` sent to another, as he once did with a general-purpose web server. He is setting up the MCP tunnel proxy for MCP tunnels on Claude Platform (research preview).

This proxy decides by hostname alone. It first looks for an exact match on the incoming hostname among the `routes` keys. Failing that, it strips the `tunnel_domain` suffix (the tunnel's assigned base domain) and matches the remaining subdomain. The path and query string are ignored for matching and reach the upstream MCP server unchanged.

Splitting the traffic therefore takes two hostnames:

```yaml
tunnel_domain: <tunnel-domain>
routes:
  boxes: http://10.1.4.20:9000
  trucks: http://10.1.4.21:9000
```

A request to `trucks.<tunnel-domain>` goes to the second upstream with whatever path and query it arrived with.